A department chair checks leveled lesson plans before they go into a shared folder. In one, the line meant to identify the earlier concept says only "prior knowledge," and he wonders whether that is acceptable when no standard code could be found.

Under the math reference of Anthropic's `k12-lesson-differentiation` skill, it is not. The teacher plan has a "Grounded in prerequisite" line, and that line must reflect which path of the fallback chain was taken: a predecessor standard from the Learning Commons Knowledge Graph, a Common Core proxy, or a concept-level description. Claude is told never to leave the line blank or generic. The reason given is that a concept-level description is always achievable even when a standard code is not. For that last case the wording is: "Prerequisite concept: [description] — specific standard not available for this state framework."